# Troubleshooting: Claude Code still contacts Anthropic while using your own provider

**Symptom.** Your organization set a provider or gateway connection in the Enterprise Admin Console, yet Claude Code in the terminal still reaches Anthropic hosts or Datadog.

**What this traffic isn't.** While a terminal uses your connection, model requests and their content leave the developer's terminal for your provider or gateway, or for the provider's base URL if you entered one. The remaining traffic comes from the sign-in, your settings, or Claude Code's own telemetry. Match the host to a cause below.

**`api.anthropic.com`, when settings download.** Claude Code sends its sign-in token at each download and receives the settings for that developer. With usage analytics on, Anthropic keeps a record of the download that includes the Claude Code version, the time, and the developer's Claude account ID.

**`api.anthropic.com`, when Claude fetches a web page.** This is the WebFetch domain check, in which the session sends the host name of each page. Turn on **Skip WebFetch domain check** to stop it.

**`api.anthropic.com` or `http-intake.logs.us5.datadoghq.com`, during sign-in.** The second address is Datadog. The sign-in sends some usage metrics to both hosts, even when **Block nonessential telemetry** is on, since Claude Code doesn't download that setting until after the sign-in.

**`platform.claude.com`.** Claude Code sends the sign-in's own tokens here to complete the sign-in, to renew it, or to end it.

**A cause to rule out.** Error reports don't explain traffic from a session under your console settings, because such a session sends none.